The `down` line produced by `pulse_compute.py`, in the morning-plant-pulse skill of Anthropic's Claude for Manufacturing plugin, names down machines that the lockout list did not catch. Besides open stops and open repair orders in the newest export, three records from the last 7 days can put a machine there: a stop of an hour or more, an older stop with no end, or an open diagnosis. They count only while that machine has made nothing since and other machines have. For a machine with no output rows, only last night's records count.